**Code review: an image transcription helper for Claude**

A teammate submitted this function, written with the Anthropic Python SDK for `claude-opus-5-5`. It should accept PNG and JPEG files and return only the transcribed text.

```python
def transcribe(image_path):
    with open(image_path, "rb") as image_file:
        data = base64.b64encode(image_file.read())
    message_list = [{"role": "user", "content": [
        {"type": "image",
         "source": {"type": "base64", "media_type": "image/png", "data": data}},
        {"type": "text", "text": "Transcribe this text."},
    ]}]
    response = client.messages.create(
        model="claude-opus-5-5", max_tokens=2048, messages=message_list)
    return response.content[0].text
```

**Finish the encoding.** Opening the file in binary mode is right, but the base64 result still needs decoding to a UTF-8 string. Write `base64.b64encode(image_file.read()).decode("utf-8")`.

**Stop hardcoding the media type.** The `media_type` inside the image block's `source` states the image format. The Claude Cookbook transcription examples match it to the file, using `"image/png"` for .png and `"image/jpeg"` for both .jpg and .jpeg. Make it a parameter.

**Select blocks by type.** A response can open with a thinking block, so position 0 may not be the text. Join the blocks whose `type` is `"text"`.

**Restrict the output.** Several Cookbook prompts close with a line such as "Only output the text and nothing else." In those `claude-opus-5-5` examples the reply was the requested content with no commentary, which is what this helper wants.

```python
def transcribe(image_path, media_type):
    with open(image_path, "rb") as image_file:
        data = base64.b64encode(image_file.read()).decode("utf-8")
    message_list = [{"role": "user", "content": [
        {"type": "image",
         "source": {"type": "base64", "media_type": media_type, "data": data}},
        {"type": "text", "text": "Transcribe this text. Only output the text and nothing else."},
    ]}]
    response = client.messages.create(
        model="claude-opus-5-5", max_tokens=2048, messages=message_list)
    return "".join(block.text for block in response.content if block.type == "text")
```